**Contact Center 5-Minute Preflight Runbook**

The Contact Center 5-Minute Preflight Runbook is the file `skills/contact-center/RUNBOOK.md` in the partner-built Zoom plugin, which lives in Anthropic's knowledge-work-plugins GitHub repository. It is meant to be run before deep debugging, and its job is to catch the most common Zoom Contact Center integration failures quickly. The runbook describes itself as an operational convention that is recommended, not a required skill file. The entrypoint for the contact-center skill is `SKILL.md`.